**Design note: escalating a large-toolset agent to Claude Opus 5.6**

*Context.* Our agent begins each conversation on Claude Sonnet 5.6 through the Claude API and hands difficult cases to an Opus model. The escalation stage exposes 60 tools with strict tool use, and users watch a status line while the model thinks.

*Escalation target.* We chose `claude-opus-5-6`. The handoff includes thinking blocks, which carry the reasoning from earlier turns. Claude Opus 5.5 is unable to read blocks that Claude Sonnet 5.6 wrote, whereas Claude Opus 5.6 reads them, so the conversation's reasoning survives the move. The same would hold if the first stage ran on Claude Fable 5.2, Claude Mythos 5.2, or Claude Opus 5.5.

*Tool count.* Sixty strict tools exceeds the per-request limit of 20 on Claude Opus 5.5. Claude Opus 5.6 has higher schema complexity limits and accepts as many as 256 strict tools, so the whole set fits in one request.

*Status line.* We use `display: "titles"`. With that setting Claude Opus 5.6 can stream thinking titles, brief phrases saying what it is working on, and we render them as progress. Titles arrive in place of a thinking summary, so the interface has no summary panel. We record this as a beta dependency: thinking titles are in beta on Claude 4 and later models.

*Refusals.* A safety classifier can decline a request to Claude Opus 5.6. That outcome is a normal response, not an error, so the agent loop inspects every response for `stop_reason: "refusal"`. It logs the refusal category when one is named and tolerates its absence.